Sharing one folder between two MCP tunnel stack installs in Claude Enterprise is something to avoid with both Helm and Docker Compose. Compose takes the project name from the folder, so the directory containing `docker-compose.yaml` should be named for the new install, for example `mcp-tunnel-3`. Helm has a different reason: a fresh directory leaves the earlier install in possession of its `values.yaml` and `rendered.yaml`.